What does the Claude API keep when you ask it to diagnose prompt cache misses? It keeps hashes and estimated token counts, never the raw text of your prompt. This record has a limited retention period, stays within the scope of your organization and workspace, and is not put to any other use. Cache diagnostics calls the record a fingerprint.